**One course from first API request to agents**

A developer who wants a single course that runs from calling Claude through the API to building agents can find it on Claude Academy. The topics include API access, evaluating prompts, prompt engineering, tool use, Retrieval Augmented Generation (RAG) with agentic search, Claude's features, the Model Context Protocol (MCP), Anthropic apps such as Claude Code, and agents and workflows. The course that gathers these nine subjects is named "Building with the Claude API."